Greta, a platform engineer, removes package registry access from a Claude Code cloud environment. Ten minutes later a colleague's session, open since the morning, still installs a package from PyPI, and she suspects the change never saved.

The edit may well have saved, because this behavior is a known exception. In an Anthropic-hosted environment, existing sessions follow a network access change within about a minute, but that applies to requests that commands such as `curl` send through the agent proxy. Certain traffic skips that proxy: requests to some package registries, npm and PyPI among them, and requests to some content delivery networks (CDNs).

When access to one of those hosts is taken away, sessions that were already open might continue to reach it. Greta shouldn't count on the removal affecting her colleague's running session.